The error handler in a language-learning app's Slack admin bot looks up each failure in a dictionary of known codes. A code that is missing from the dictionary would raise a second error and hide the first.

The bot calls the Claude Tag API (beta, Claude Enterprise organizations only), whose errors can carry `error.details.error_code`, with values such as `credential_already_exists`. That field might gain values at any time. Code should accept an unknown one as a plain string and handle the response by its HTTP status.

```python
KNOWN = {"credential_already_exists", "domain_already_exists"}

def classify(status, error_code):
    if error_code in KNOWN:
        return error_code
    return status  # unrecognized code: decide by HTTP status
```

In this Python helper, a `429` with an unfamiliar code goes down the ordinary `429` path: wait for the seconds in `retry-after`, then resend. The raw string can still go into the log.